**Five misconceptions about Inference hooks file checks**

File checks are a beta part of Inference hooks, which only Claude Enterprise organizations can use. With **Check files** on, Anthropic sends a file frame to the organization's AI security server, and the server's verdict decides that upload.

**"Every upload passes through our server."** Some don't. Anthropic can refuse a file with no frame, such as one over your size limit, and a file that no file check covers can proceed with no frame. If content has to be sent and Anthropic can't read the file, there is no frame either, and the **Failure handling** setting decides.

**"One frame equals one file."** A document attached in a chat or a project can produce two unlinked frames, and a fresh upload produces another. Each has a separate `request_id` and a separate verdict. Judging each frame on its own contents keeps the answers consistent.

**"A Microsoft Purview label proves the file's classification."** `sensitivity_labels` repeats what the file says. Because a label is only text inside the file, a person who can edit the file can alter or strip it.

**"`too_large` means the upload exceeded our size limit."** This `reason` belongs to `sensitivity_labels.type` `unreadable`, which means that the file can hold a label but Anthropic couldn't read one for a reason in the file. `too_large` refers to the label data, or the structure holding it, and is unrelated to the file size limit.

**"`encrypted` and `legacy_binary` identify all such files."** Not every encrypted or rights-protected file gives `encrypted`. An older binary Office file gives `legacy_binary` only when no label could be read, and `found` otherwise. The remaining `unreadable` reasons are `damaged` and `null`, which applies when nothing else fits.